Priya manages platform engineering at a logistics firm and wants one view that answers a simple question: how much has each developer spent so far, and what ceiling applies to them? Listing the configured caps doesn't tell her, since many people inherit a group or organization default.

On a Claude apps gateway, the call she needs is `GET /v1/organizations/spend_limits/effective`. It returns Anthropic's `SpendSummary` schema, where every row pairs one principal (a developer) with one period and holds the resolved cap, the period-to-date spend, and an `actor` object.

Two details are specific to the gateway. The `user_id` field is the OpenID Connect (OIDC) `sub`, the stable user ID that her identity provider (IdP) assigns. Each row also has a `groups` array listing the IdP groups the gateway last saw for that principal.